**How to finish the review output in clinical-note-extract**

In the clinical-note-extract skill, from the healthcare plugin in Anthropic's GitHub repository anthropics/healthcare, Step 4 turns values extracted from clinical notes into a review. Its aim is a presentation that a clinical reviewer can check line by line in seconds, followed by a handoff of the structured JSON. After Claude renders the review table of extracted variables, the skill tells it to add three items underneath.

1. **State completeness.** Claude gives one line with the number of fields requested, the number populated and the number null. A null is a field that has no value and has an explicit reason recorded, and the line breaks the nulls down by that reason. The skill's model line reads:

   ```
   12 requested · 9 populated · 3 null (2 not mentioned, 1 redacted)
   ```

2. **List the flags.** Claude writes a bullet list that covers four kinds of issue: range violations, unvalidated codes, conflicts and the long-note caveat. A range violation is a numeric value that is out of bounds. An unvalidated code is a code-typed field for which MCP (Model Context Protocol) was unavailable or had no match.

3. **Offer to save the files.** Claude offers to write `records.json` and the review itself to this location, or to a path that the user chooses:

   ```
   ~/.claude/data/healthcare/clinical-note-extract/<run-id>/
   ```

The third item is worded as an offer, and the directory shown is one of two choices open to the user.